A reading of **Not copied to your storage** under **Cases, transcripts** on the Claude Console Workspaces page is something you can correct yourself. It applies to an Enterprise Frontier Safeguards workspace (beta) on Claude Platform on AWS. Go to the workspace's Data retention page at platform.claude.com/data-controls/retention, pick your bucket under **Safety Case and Transcript storage**, and click **Save**. That setting decides where Anthropic sends the Transcripts and Safety Cases your team reads. A missing entry or a different bucket is another matter and goes to your Anthropic account team.